Halfway through a nightly cleanup job, Ingrid's network connection dropped. The job had been retiring an unused identity provider from her bank's Anthropic organization, and she can't tell whether the request went through. She considers keeping a local file of finished steps so that nothing runs twice.

For this call the file is unnecessary. The Claude API's Archive Federation Issuer endpoint, `POST /v1/organizations/federation_issuers/{federation_issuer_id}/archive`, is idempotent. Calling it on a federation issuer (a registered external OIDC identity provider) that is already archived returns that issuer with its original `archived_at` value.

Ingrid can simply send the request again, using an OAuth access token with the `org:admin` scope, since Admin API keys are not accepted. If the first attempt succeeded, `archived_at` still shows the time of that first archiving, not the time of the retry.